# Review of a help-desk draft about Claude Desktop's automatic copy

The draft below describes how Claude Desktop on third-party (3P) automatically copies data stored on a computer under an earlier third-party configuration. Each claim needs a correction.

> "Scheduled tasks arrive exactly as you left them."

Only partly true. A task keeps its on or off state, but earlier tasks can arrive turned off if the user had already made a scheduled task in the same tab (Claude or Code) under the new configuration. Each task also arrives with **Default model**, so tell users to set the model again.

> "Uploaded plugins always come over, turned on."

Two errors. Each uploaded plugin keeps whichever state it had, on or off. The copy also skips uploaded plugins when the administrator has turned off plugin uploads with `userPluginUploadsEnabled`.

> "If something looks wrong, remove the copy and restart to run it again."

Delete this advice. The **Remove** button, under **Import history** in **Settings > Import & export**, deletes the copied sessions and the projects copied with them, and the app does not copy them again later.

> "Removing the copy deletes every copied project but leaves its memory notes."

This is wrong for Claude Desktop 20.24353.0 or later. There, **Remove** deletes a project's memory notes together with the project, and it keeps any project in which the user started a chat, a task, or a Code session. State the version in the article.